Testing the channel notification flow in Claude Code is the job of one plugin in the Claude plugin marketplace on claude.com. It gives the tester a web chat running on localhost to exercise that flow, and its listing calls it a test surface. That plugin is Fakechat.